Before a strategy meeting, a business development analyst at a pharmaceutical company needs two things about Parkinson's disease: who is developing drugs for it, and what those companies measure in their studies. He had planned to list the companies on Monday and read their study records on Tuesday.

With the ClinicalTrials.gov connector in Claude, one prompt covers both steps:

```
What companies are developing drugs for Parkinson's disease? Analyze their trial endpoints
```

This is competitive intelligence and pipeline analysis, one of the connector's example use cases. The connector includes `search_by_sponsor`, which finds trials funded by specific companies or institutions, and `analyze_endpoints`, which compares endpoints (outcome measures) across trials. On a Team or Enterprise plan, an organization owner adds the connector through Admin settings > Connectors > "Browse connectors" > "ClinicalTrials.gov" > "Add to your team".